Laravel Boost enables real-time assistance with Laravel's conventions and best practices while a developer codes, according to its Claude marketplace listing. The listing ties this to how the plugin runs: it operates as an MCP server via `php artisan boost:mcp`, which gives Claude direct access to the Laravel application's structure and capabilities, and that access is what makes the real-time help possible.